**Opening an interactive session with or without a first request**

When a developer already knows the first thing to ask, such as repairing a broken build, the request can be passed on the command line and Claude Code will open interactively with that text as its initial prompt:

```bash
claude "fix the build error"
```

The general form is `claude "task"`. If there is no opening request yet, an interactive Claude Code session begins from the terminal with the bare command `claude`.